Revocation of Anthropic's access to a customer-managed encryption key (CMEK) works on the same timeline as disabling the key: either change can take up to 1 hour to apply in Claude. Requests that are in flight during that hour might still succeed. Once the hour has passed, requests fail. Within about an hour of the key being disabled, Anthropic can no longer decrypt the data that the key protects.